Late on a busy afternoon, a QA lead for a voice-assistant team sees one model log a 30-second response delay. The request had been rejected and resent three times, with sleeps in between, and she wonders whether the model is really that slow.

The audit checklist in the eval-audit-and-sweep skill, from Anthropic's "Picking the Right Model" workshop, treats that sleeping time as a fact about the test rig. Time-to-first-token (TTFT) should run from the moment the final, successful request is sent until its first token arrives, and time-to-last-token (TTLT) from that same send until its last token. Both leave out client-side retry loops and their backoff sleeps, time waiting in a local queue or semaphore, connection setup that a real deployment would amortise away, and post-processing after the stream closes. The waiting is recorded as wall-clock overhead, outside the model-latency column.